**PDF support in Adobe for Claude: export only, right?**

No. Turning designs into shareable PDFs is one of six PDF tasks that Adobe for Claude, the Adobe plugin in the Claude marketplace, lists under creating, reviewing, and refining PDFs. The plugin also organizes pages, edits content, redacts sensitive information, and adds annotations. The sixth task is review, which takes place in an interactive viewer where you look over documents. That means a PDF can be changed and marked up as well as produced from a design.